When field technicians need a Zoom meeting inside their own Android app, one pattern keeps the meeting in the default UI, obtains attendee join tokens from the backend, and layers in device telemetry along with service-quality diagnostics. The Zoom plugin for Claude, in the anthropics/knowledge-work-plugins repository, calls this pattern the field-service meeting embed and lists it as Scenario 1 of its Android Meeting SDK skill.